**Invalid PEM or a mismatched client key on a runner**

A file that isn't valid PEM, or a client key that doesn't belong to the client certificate, is what to look for when a Claude Code runner's own TLS files are the problem. You can recognize this case from the session's failure message: it contains `reach the self-hosted agent proxy at`, and its reason says that the runner couldn't use its certificate authority (CA) or client certificate files. Inspect every one of those files used for the self-hosted Agent Proxy.